Priya is building a travel-booking server on the Model Context Protocol (MCP). Her users retype their home airport on every trip, and she is weighing three fixes: storing form templates on her server, inventing a special request for pre-filled forms, or insisting that every field arrive with a value.

MCP already weighed those same three ideas. SEP-1034, a Standards Track proposal created 2025-07-22 with status Final, covers elicitation, the mechanism by which tools request information on demand. It rejected server-side templates, a new request type and required defaults. It chose an optional `default` field on `StringSchema`, `NumberSchema` and `EnumSchema`, following `BooleanSchema`, which already had one.

Priya therefore adds `default` to the airport property of her `requestedSchema`:

```typescript
homeAirport: { type: "string", title: "Home airport", default: "LIS" }
```

SEP-1034 is a historical record of the accepted design, and the current MCP specification holds the authoritative requirements.